The primary owner of a Claude Enterprise organization is the only person who can turn on the Analytics API and create Analytics API keys, the credentials used to call the Claude Enterprise Analytics API. That authority covers the claude.ai side. The Claude Code Analytics API relies on a Console Admin API key, and the role that creates that key is an organization admin, working on the Admin keys page in the Claude Console.